On Monday morning, an operations analyst at a news publisher finds that an agent deployed on the Claude API platform produced nothing over the weekend. He suspects a colleague put it on hold, but chat history doesn't settle the question.

Deployment changes appear in the Claude Compliance API activity feed, listed with `GET /v1/compliance/activities`. A pause is logged as `platform_agent_deployment_paused`, and a resume as `platform_agent_deployment_unpaused`. The other lifecycle types are `platform_agent_deployment_created`, `platform_agent_deployment_updated`, `platform_agent_deployment_archived` and `platform_agent_deployment_deleted`. If somebody ran the deployment on demand, the feed shows `platform_agent_deployment_run_triggered`.

He passes the types he cares about in `activity_types[]`:

```http
GET /v1/compliance/activities?activity_types[]=platform_agent_deployment_paused
```

A page can hold fewer than `limit` activities while `has_more` is `true`, so he keeps paging until `has_more` is `false`.